An account manager at an online marketplace signs up two new sellers on the same afternoon: a sole craftsperson and a registered furniture company. Both need to be verified, and she wonders whether Claude can add them to her verification account or only read what is already there.

The Sumsub integration for Claude includes three creation tools:

```
applicant_create_individual
applicant_create_company
verification_link_create
```

They match what the Claude marketplace listing promises, which is that users can connect a Sumsub account to onboard applicants and generate verification links in plain language. By name, `applicant_create_individual` fits the craftsperson and `applicant_create_company` fits the furniture business, while `verification_link_create` covers the verification link. Among the 18 tools in the listing, these three are the only ones with "create" in their names.